An HR assistant built on Claude tells an employee how many vacation days she gets, but it leaves out an exception for part-time staff. The exception is in the policy document, several pages away from the vacation table. The developer checks the prompt that Claude received and finds the table there and the exception missing.

The assistant uses Retrieval Augmented Generation (RAG), which splits documents into pieces called chunks and sends Claude only the ones judged relevant to the question. A known pitfall is that the retrieved chunks might not contain all the context needed for the answer. Claude was given the selected text in place of the full policy, so the gap arose in retrieval. The developer should review how the policy is chunked and how the search selects chunks, since every chunking approach has tradeoffs.